**My retry loop treats every file 404 as "not there yet" and never finishes**

Python code in a Claude Managed Agents `limited` cloud sandbox polls a Claude API file download. It keeps getting 404, so I assume the file is slow to appear. Longer backoff?

**Answer:** Before tuning the backoff, find out which organization owns the API key your code sends. In Managed Agents (beta), file upload and download requests made from a `limited` sandbox, meaning one with restricted network access, can return a 404 whose message doesn't name the cause. It therefore looks just like a missing file even when the file isn't the problem. If the key belongs to another organization, make the download from outside the sandbox. Uploads that return 404 get the same check and the same fix.